**Getting results first, without preamble, in Claude Code**

A Claude Code user who wants replies that open with the result, leaving out introductory text and running narration, has had a built-in option since release 2.1.237. Thoroughness is unchanged according to the changelog: Claude does the work just as fully while saying less around it. The option is an output style named "Concise", found in the Output style entry of `/config`.